Because adding a page to someone's workspace is a write action, a skill in Anthropic's small-business plugin first states where the new Notion page will go and leaves existing pages untouched. Should the Notion connector be unavailable that run, the owner is told and receives the house-style HTML artifact instead, so the work still arrives. This behavior applies when the owner's stored `Output preference` is set to `notion`.